A software company's cleanup script compares its build manifest with the organization's plugin list and deletes leftovers. In a dry run, it flags a plugin that a support lead built by hand.

The inventory in the Claude Enterprise Plugins API includes plugins that members and administrators add in claude.ai, and deletion is permanent. Before treating a plugin as the pipeline's own, the script must check `created_by`. It must be an `api_actor` whose `api_key_id` is one of the pipeline's keys:

```json
"created_by": { "type": "api_actor", "api_key_id": "apikey_01Nq9vN6rT2zH7uW4bX5mR8s" }
```

Any other value, including `null`, does not establish that the pipeline created it. Deleting also removes versions that other people added, so the script applies the same check to each version, reading every page of `GET /v1/organizations/plugins/{plugin_id}/versions`. If any version fails, including one with `null`, the script must not delete automatically.